**Handling a safety classifier block on Claude Fable 5**

When an application on Claude Fable 5 hits a safety classifier block, it can detect the block and fall back to another model, Opus 4.8. That fallback can happen on the server side, or on the client side through the SDK. Both approaches, together with streaming behavior and billing changes that were new as of June 2026, are explained in the Claude Cookbook recipe "Classifier fallback and billing for Claude Fable 5".